An engineer at a home-energy dashboard company has the old self-hosted Claude Managed Agents server running on a restored database and needs a way to send it corrections.

The work takes two terminals. On Kubernetes, the first one forwards the server's port and stays running:

```bash
server=$(kubectl -n cma-server get deployment -l anthropic.com/role=server -o jsonpath='{.items[*].metadata.name}')
kubectl -n cma-server port-forward --address 127.0.0.1 svc/$server 8400:8400
```

Here `$server` is the name of the server's Deployment. In the second terminal, he points his client at the server and makes the record corrections there.

Docker Compose deployments also use a second terminal with the client pointed at the server, with one restriction. `docker compose` must not run in it, because the command would pass the client's variables to the server. Compose commands belong in the first terminal.